A demo's `start.sh` in anthropics/claude-quickstarts does not look in the parent `self-hosted-sandboxes/` directory for resource IDs. Those IDs would nevertheless be recorded there, for every demo underneath, if a `claude-lock.json` had been left in the parent by a setup run started from it. The webhook demo's README traces this to how lockfiles are located: one sitting in any directory above the working directory is picked up by `ant apply`.